The environment key works on all three of these Environments Work calls in self-hosted Claude Managed Agents (beta): queue statistics, stop, and List Work Items. The organization API key works on the first two, and List Work Items rejects it, so send `Authorization: Bearer $ANTHROPIC_ENVIRONMENT_KEY` when listing. For statistics and stop, use the organization API key from a machine other than the worker host. Placing `ANTHROPIC_API_KEY` on the worker host would expose an organization-scoped credential to the agent's tool calls.